A retired schoolteacher keeps hearing about a fund at her investment club and wants to read its public details and paperwork before the next meeting, without hunting through several web pages. Franklin Templeton Funds and Insights, a plugin listed in the Claude marketplace, covers this kind of request. It lets users explore public Franklin Templeton fund information, fund document links and published investment insights.

She would start from the plugin's marketplace listing, which has an "Add to Claude" link. The listing describes three things a user can do with it: ask about a fund or product, find available documents, or search recent investment research. For her meeting, she could ask about the fund first, then ask which documents are available for it, and finally search recent research. What the plugin returns is informational and is not personalized investment advice.